During a long job, an event-ticketing platform's status page flips to "idle" once, even though the venue descriptions are far from complete. The developer wonders whether the Claude Managed Agents (beta) agent has stalled.

The agent is using dynamic workflows: it started a workflow run, and the server created threads (separate contexts within the session) for the run's pieces. While a run is running, the session stays `running`. The only `session.status_idle` sent in that time has the stop reason `requires_action`, and it comes when no thread is working and one thread waits on the client.

So the single idle points at the platform's own code, which owes an answer, for example to a custom tool call or to a call paused for confirmation. The status page can label it as waiting on the client. This holds for running runs only; a paused run doesn't keep the session `running`.